**Q: I've used Retool for years and mostly care about resources. I remember seeing that the Claude plugin has TypeScript-related resource tools as well as list and get. Am I right?**

You are right. The Retool plugin in the Claude marketplace lists four resource tools, and two of them have TypeScript in the name:

- `retool_list_resources`
- `retool_get_resource`
- `retool_get_resource_typescript_definitions`
- `retool_execute_resource_typescript`

The first two are the list and get tools you would expect. The other two are named for getting a resource's TypeScript definitions and for executing resource TypeScript. Configuring resources is also one of the tasks that the Retool listing says you can do directly from Claude Chat or Code.